An unconverted `Lead` match gets special handling in the `crm-autopilot` skill of Anthropic's small-business plugin. The skill reports the person as a lead and logs the activity with `WhoId` set to the lead's `Id` and with no `WhatId`, the field that would otherwise point to the deal. The reason is that Salesforce rejects an activity naming a Lead and an Opportunity together. The owner is told that the deal is unset and that it attaches once the lead is converted.